**What counts as an artifact in Claude**

When someone asks Claude for a document, a slide deck, a design, a spreadsheet, a whiteboard, a dashboard or an animation, the result opens in a panel beside the conversation. Work that Claude builds this way and keeps open next to the chat is called an artifact. Each artifact also has its own page and its own link, which lets a team share it and collaborate on it without leaving Claude.

That page is the defining feature. Claude can also produce things beside the chat that are not artifacts, such as a file to download or an export to PowerPoint or Google Docs. An artifact differs because teammates can share and edit its page right in Claude.

Claude hosts the page. Once the artifact is shared, everyone opens the same page and sees the artifact together with its comments. They do not see the conversation in which the creator worked with Claude.

There are two ways to request an artifact. A person can name the kind, such as a Claude Doc, or describe the work and let Claude pick what fits the task. Some work matches none of the standard kinds. A quiz and a planner are two examples, and Claude builds a custom artifact for them.

The available kinds depend on the plan. Every plan, including Free, can make Claude Docs, Slides and Design. Paid plans (Pro, Max, Ultra, Team, Enterprise) add Claude Sheets (in beta), Claude Whiteboards (in beta) and Claude Data for dashboards. Team and Enterprise add Claude Motion (in beta), and on those two plans an organization owner decides which kinds members can use.